# Design Review Notes: A News Assistant Using Claude on Amazon Bedrock

A teammate's plan proposed adding tool use, the mechanism by which Claude obtains outside data through the application's server, to a chat app that answers questions about recent news. The review raised three points.

**1. The plan says "Claude fetches the headlines."**

That sentence assigns the job to the wrong party. In the tool use flow, Claude's move is the tool request: it analyzes the user's question and asks our server for the specific external data it needs. The fetching happens in the next step, data retrieval, where our server runs code to collect the requested information. The plan needs a server-side function for this.

**2. The plan ends once the headlines are fetched.**

Retrieval is only part of the server's duty. After the code has run, the server must send the data back to Claude, since Claude writes its answer from that data. The plan should show the return trip as its own task.

**3. The task list starts with wiring up the request.**

The order taught in the Claude Academy course on Claude with Amazon Bedrock is a better template. Developers there often proceed like this:

- The tool function, meaning the retrieval code from point 1, gets written first.
- A JSON schema specification is created next.
- Handling for the ToolUse and ToolResult parts follows, covering Claude's request for data and the server's reply.
- The schema is then included with the request sent to Claude.

**Requested changes:** reword the fetch step so the server owns it, add the task that returns data to Claude, and reorder the list to begin with the tool function.